**Confirming that every agent saw the clock**

After wiring an elapsed-time line like `[elapsed 252s]` into a Claude agent team, a developer needs evidence that both the lead and its helpers received it. That evidence sits in the log each run produces, and a brief closing smoke test demonstrates it. Beyond this check there is no sample problem to solve, so question, prompts and tools all come from the developer. The notebook arranged this way is the Claude Cookbook's Python recipe "Multi-agent teams under latency pressure and budgets".